**I send messages between my Claude Code sessions, and I used to have no idea when one never arrived. Is there any feedback if the other side won't take it?**

Claude Code 2.1.238 added feedback on August 20, 2026 for two cases of cross-session messaging. The first is refusal. Sending to a session on the same machine that refuses inbound messages, for example one set to `crossSessionInbound: "refuse"`, used to look like a silent success, and the release made it report "refused" to the sender. The second is dropped messages. When a session's inbox drops what you send because of a rate limit or a full queue, it tells your session, where earlier the messages vanished silently.